**Briefing: TikTok Ads by Markifact**

TikTok Ads by Markifact is a plugin listed in the Claude marketplace at claude.com/marketplace/plugins/tiktok-ads-by-markifact. Its purpose is to let a person create, manage and report on TikTok Ads in Claude. The capabilities described below are Markifact's own claims, as given in its listing.

The plugin works through a component that the listing calls Markifact's TikTok Ads MCP. Each of the three activities in the plugin's description corresponds to something that this MCP does.

**Creating.** Markifact says that the MCP builds campaigns, ad groups and ads. Two ad formats are named, video ads and image ads.

**Managing.** The listing names three things that the MCP manages: budgets, statuses and targeting.

**Reporting.** According to Markifact, the MCP pulls TikTok Ads reports. One kind is singled out by name, GMV Max, which the listing includes among the reports that can be pulled.

One condition applies to the work that alters anything. In the listing's words, "Every change waits for your approval." A new ad group, an adjusted budget or a different targeting setting is therefore held until the user agrees to it. The statement covers every change, so it applies to building campaigns and ads as well as to managing budgets, statuses and targeting.